Choosing the `auto` permission policy for a Claude Managed Agents agent adds a duty to the application: a tool call may pause, and the loop reading session events has to respond. Unwatched runs respond `deny`, and no run should respond `allow` to everything. In PHP, the policy object is `BetaManagedAgentsAutoPolicy::with()`, wrapped in a default config that the toolset receives as `defaultConfig:`.

```php
$defaults = BetaManagedAgentsAgentToolsetDefaultConfigParams::with(
    permissionPolicy: BetaManagedAgentsAutoPolicy::with(),
);
$toolset = BetaManagedAgentsAgentToolset20260401Params::with(
    defaultConfig: $defaults,
    configs: [
        BetaManagedAgentsWebFetchToolConfigParams::with(enabled: false),
        BetaManagedAgentsWebSearchToolConfigParams::with(enabled: false),
    ],
);
```

This code needs PHP SDK 1.0.0 or later.